`TurnOffAllAICompanions(deleteAssets)` turns off all Zoom AI Companion features in the Zoom Meeting SDK for Windows. It belongs to `IMeetingAICompanionController`, and its bool argument decides whether meeting assets are kept or deleted. The example in the partner-built Zoom plugin of Anthropic's knowledge-work-plugins repository calls it only after two checks pass, `IsTurnoffAllAICompanionsSupported()` and then `CanTurnOffAllAICompanions()`.

```cpp
if (aiCtrl->IsTurnoffAllAICompanionsSupported()) {
    // Can turn off all AI features
    if (aiCtrl->CanTurnOffAllAICompanions()) {
        bool deleteAssets = false;  // Keep or delete meeting assets
        aiCtrl->TurnOffAllAICompanions(deleteAssets);
    }
}
```